GitHub access in Claude Tag is an optional part of setup. It connects Claude to repositories through the Claude GitHub App, Claude's own GitHub identity, and it is needed only when a team will hand Claude code work. That work covers branches, pull requests, review, and CI follow-up. An organization whose teams plan none of these tasks can leave GitHub unlinked.